**When does a customer need a secret to add a custom connector in Claude?**

Only one condition makes it necessary: the remote MCP server's authorization server requires confidential-client authentication. In every other case, a customer adding the server to Claude by URL as a custom connector can go without it, because the dialog treats that value as optional. The value in question is the OAuth client secret, and developers should demand it for confidential clients alone rather than from every customer who connects.